What triggers it, which emails match, what should happen, and how urgent it is: these four questions come first when Claude builds an email listener in Anthropic's Email Agent Demo. They correspond to the event type, the filter conditions (sender, subject keywords, time-based), the actions (notify, archive, star, mark as read, add label) and the priority (high, normal or low). Extracting them from the user's request is the opening step that the listener-creator skill instructs Claude to take.